A marathon training planner runs on Claude Sonnet 4.6 with thinking on and consults a stronger model several times per session. Its developer read that discarded reasoning can raise the cost of those consultations and wonders whether extra configuration is needed.

None is, provided the request leaves `clear_thinking` (the context editing setting that removes past thinking) unconfigured. In the beta advisor tool (header `advisor-tool-2026-03-01`), advisor-side cache misses arise when `keep` is anything but `"all"`, because the advisor's quoted transcript then shifts each turn. These models keep all thinking turns by default and avoid that:

- Claude Opus 4.5 and later Opus models
- Claude Sonnet 4.6 and later Sonnet models
- Claude Haiku 5.5
- Claude Fable and Claude Mythos models

Explicitly choosing another `keep` value brings the misses back, as does moving to Claude Haiku 4.5 without setting `keep: "all"`.